Fewer reassignments and fewer handoffs to higher support tiers both suggest that a ticket router, Claude-based or otherwise, is making accurate first decisions. Reassignments after the initial routing should stay under 10 percent, and the strongest systems see 5 percent or less; that figure is the rerouting rate. Moves up to a higher tier should stay under 20 percent, with best-in-class systems at 10 percent or less; that figure is the escalation rate.